Lena is scripting an inventory export and tries to reach the second batch of tunnels by sending `page=2`, as she would on many websites. That is not how this parameter is meant to be filled.

List Tunnels in the Claude API (`GET /v1/tunnels`) paginates with an opaque cursor, which is a string to pass back unchanged without interpreting or constructing it. Each response carries the cursor in its `next_page` field, and the following request puts it in the optional `page` query parameter:

```bash
curl -G https://api.anthropic.com/v1/tunnels \
    --data-urlencode "page=$NEXT_PAGE" \
    -H 'anthropic-version: 2026-10-21' \
    -H 'anthropic-beta: mcp-tunnels-2026-06-22' \
    -H "Authorization: Bearer $ANTHROPIC_API_KEY"
```

`$NEXT_PAGE` holds the previous response's `next_page` value. Her first request omits `page`, and she stops when `next_page` is null. The Tunnels API is in research preview, requires the beta header shown, and may change without a deprecation period.